**What happens the first time Claude Code runs**

A first run of Claude Code normally brings up a request to log in. Holders of a Claude subscription or a Claude Console account follow the prompts and finish authenticating in a browser, after which the login is stored. Some users never see that request. They were instead asked whether to use an API key and approved it, which happens when the `ANTHROPIC_API_KEY` environment variable has been set.